Teams that reach Claude through Microsoft Foundry, Claude Platform on AWS, Amazon Bedrock (bedrock-runtime included) or the Claude API can all give Claude the ability to view and modify files. The same holds for Claude Models on Google Cloud, whether Anthropic managed or Google managed. On each of these platforms the feature that provides this, the text editor tool, is listed as stable.